**Short version, please: what does the outreach-composer skill check in a draft email?**

The Slop Test, a reference file of the outreach-composer skill in Anthropic's small-business plugin, starts with four fast checks that Claude applies to an outreach draft before the business owner sees it:

1. Would the owner say this sentence out loud?
2. Could this message go to a different company with two words changed?
3. Does it open with a compliment about the prospect's business?
4. Does it contain a phrase the owner has never used?

A draft should get a yes on the first question and a no on the other three. All four look for signs that the copy reads as machine-written.